Who should be able to reach the server, and as whom? That question decides how a remote MCP server lets Claude in. If every person should connect under their own account on your service, the method is OAuth 2.0. If one fixed API key or bearer token should accompany each of Claude's calls in a request header, the method is a static credential. If knowing the URL is enough to send requests, the server runs with no authentication. Claude accepts these three approaches.